**Code review: moving an agent from the Claude API to Amazon Bedrock**

This review covers a change that ports a Claude Managed Agents application to Amazon Bedrock, where the feature is in beta. Five items block the merge.

**1. Remove the web tool entries.** The agent toolset, which is the agent's set of built-in tools, has `configs` entries that switch off web search and web fetch. Neither tool is available on Amazon Bedrock, and a request that names one in `configs` returns a 400 error even when the entry only disables it. Delete both entries.

**2. Replace the MCP server URL.** On Amazon Bedrock an MCP server is an AgentCore Gateway, identified by its Amazon Resource Name (ARN). The gateway holds the credentials for its tools. It also sets the tool names, so check every place where the application matches on a name.

**3. Drop the Skills API calls.** That API doesn't exist here, and neither do prebuilt skills. Package each skill as a folder in the sandbox where the tools run. If the sessions use AgentCore Runtime, the folders can be in Amazon S3.

**4. Change the multiagent type.** The agent uses `multiagent_20261001`. Amazon Bedrock offers only `coordinator`, and advisors are unavailable too.

**5. Add handling for calls that wait.** The client has no code path for a tool call that pauses for approval. The gap is easy to miss, because the agent toolset's calls don't wait by default on the Claude API. On Amazon Bedrock they can, so the client has to respond to confirmation requests.